Because computing back pay is specialist work, a figure Claude calculates is not meant to be asserted or paid without a specialist's review. The line showing the amount therefore bears the tag `[verify — consult wage-and-hour counsel before asserting or paying]`. This rule is part of the wage-hour-qa skill in the employment-legal plugin of Anthropic's claude-for-legal repository, which describes itself as scaffolding rather than opinion.